**Provider changes that need no breaking-change finding**

Loosening a rule is safe in a provider review: validation may widen, a required item may become optional, and a forced replacement may relax to an update. Adding things is safe too, including resources, data sources, optional arguments, computed attributes and accepted values, as is behaviour that only something new can reach. A deprecation passes if it keeps the behaviour, and so does a fix for what failed for everyone, unless it merely raises the error earlier, which falls under a separate, conditional allowed case. These exemptions come from the Anthropic Terraform provider's REVIEW.md.